**We have a HIPAA-ready Enterprise plan and a signed BAA, so I assume Claude Cowork is automatically covered. Right?**

Not automatically. Your Business Associate Agreement (BAA) covers Cowork sessions in Claude Desktop only once the Primary Owner has applied the HIPAA configuration to Claude Code (local mode) and Cowork (local mode). Until then, Cowork is available, but its use falls outside the BAA.

Applying the configuration has a trade-off: Cowork in the cloud, where tasks run on Anthropic's infrastructure instead of the user's computer, is no longer available. Also remember that organizations with HIPAA enabled have Cowork off by default, and an Owner turns it on in **Organization settings > Cowork**.